# When a SCIM deletion leaves a user's memberships in place

Deleting a user through SCIM (directory provisioning) does not always remove that person's organization memberships. If another SCIM directory still lists the user, the deletion can leave every membership intact. Anthropic's Compliance API flags this on the `scim_user_deleted` activity from `GET /v1/compliance/activities` by setting `retained_by_another_directory` to `true`.

A `null` or missing value does not prove that a membership was removed. It covers that case, but also a user who had no memberships to remove and a deletion for which the result was not determined.